**Q: `anthropic_models` with `max_items = 0`: that fetches everything, not nothing, right?**

Right. In the Anthropic Terraform provider (public beta), the `anthropic_models` data source lists Claude models, and its optional `max_items` argument is a Number that sets the maximum number of items to fetch. A value of 0 behaves the same as leaving the argument unset: all items are fetched. To limit the result, give it a positive number.

```hcl
data "anthropic_models" "everything" {
  max_items = 0
}

data "anthropic_models" "capped" {
  max_items = 5
}
```

The first block fetches every model that passes the lifecycle filter, and the second fetches at most five.